Last week Diego's Claude Code sessions picked up his team's `AGENTS.md`. This week they don't, and the only change is a small `CLAUDE.local.md` that he created in the mobile app's folder.

That file is the cause. Under `claude-md-or-agents-md`, the default mode of Claude Code's built-in agents-md plugin, `AGENTS.md` is loaded only for a project with no instruction files of its own. A `CLAUDE.md`, `.claude/CLAUDE.md` or `CLAUDE.local.md` in any directory from the root down to the working directory leaves the whole project to the Claude Code engine, and the plugin stays out.

Four things do not count as the project's own files: the organization's managed file, the person's `~/.claude/CLAUDE.md`, a `.claude/rules` file and an added directory's `CLAUDE.md`. Diego can remove the local file, or set the plugin's `instructionFiles` option to `claude-md-and-agents-md` to load both kinds.